All that a genealogy site's admin sees is a terse notice that workspace settings failed to update. He had picked the company's Amazon S3 bucket under both storage settings and clicked save.

The bucket is customer-owned storage for Enterprise Frontier Safeguards (beta), configured in the Claude Console. Two errors share one remedy: this bare update failure, and the message that Anthropic can't check the bucket's setup. For either one:

1. Look at **Sealed Safety Data storage** and confirm that the bucket is still selected.
2. Do the same under **Safety Case and Transcript storage**.
3. Save again.

A second occurrence of the error is the point at which to contact your Anthropic account team.